**I edited the organization ID in the EFS deploy command. Is that why Test setup fails?**

*Amazon S3, Enterprise Frontier Safeguards. The error is "Anthropic could not assume the verify role".*

It can be. For customer-owned storage in Enterprise Frontier Safeguards (EFS, in beta), the external ID and role names come out right when you run the Claude Console **Connect storage** dialog's command unmodified.

After an organization ID edit, run the dialog's command again. Terraform may halt because the organization ID changed, and its message then names what to add. With CloudFormation, don't simply rerun if your stack's name differs from the command's. Follow the checks for a changed `RoleDigest` instead, starting with **Created time** and `BucketName` on the stack whose deploy succeeded.